**When leaving the loop body does not mean the work is done**

Starting a sandbox for a work item and continuing to the next item ends the loop body while the session's work is still under way. By default, the work poller for self-hosted Claude Managed Agents (beta) posts a stop signal at that moment. Such a loop should disable the behavior, and the worker inside the sandbox must post the stop after the session's work ends. The switch defaults to `true` (Python: `True`). Give it `false` (Python: `False`; Go: `param.NewOpt(false)`) under the name `auto_stop` (TypeScript: `autoStop`; Go: `AutoStop`).